Launch morning for a beekeeping-supplies advice bot goes badly: whatever a customer asks, the call to Claude comes back with the same refusal, `"Outbound web identity federation is disabled for your account"`. The bot uses Claude Platform on AWS, the Anthropic-operated offering reached through an AWS account.

The message means the AWS account skipped a one-time setup step, and it is the most common setup error. The Claude Platform on AWS gateway calls `sts:GetWebIdentityToken` server-side to mint a JWT, a token that it forwards to Anthropic. That STS capability, outbound web identity federation, is disabled by default on every AWS account, so no request succeeds until it is turned on. The developer enables it once for the account with the AWS CLI:

```bash
aws iam enable-outbound-web-identity-federation
```